**Q: What kinds of apps is Claude's Citations feature meant for?**

Anthropic's June 23, 2025 announcement of Citations, the API feature that ties Claude's answers to passages in source documents, gives three example use cases.

- **Document summarization:** concise summaries of long documents, such as case files, with each key point linked back to its original source.
- **Complex Q&A:** detailed answers across a large corpus of documents, such as financial statements, with each element of the response traced to specific sections of the relevant texts.
- **Customer support:** systems that answer complex queries by referencing multiple product manuals, FAQs and support tickets, citing the exact source of the information.

Anthropic presents these as cases where developers can build AI solutions with enhanced accountability.